**Which agent identity settings aren't finished once they're in the server config? I heard some have to be passed to `export-issuer` as well, on self-hosted Claude Managed Agents.**

Two of them. `export-issuer` produces the files you publish on your web host, and it needs these values too.

`agent_identity.published_key_files` lists extra PEM public keys for the key set. They reach your web host only after you give the list to `export-issuer` and publish its files again.

`agent_identity.jwks_uri` is the URL that the issuer's discovery document gives for the key set, `<issuer>/.well-known/jwks.json` by default. Set it only if you host the key set somewhere other than under the issuer URL, and then give it to `export-issuer` too.